Bain & Company's rollout of Claude paired access with enablement and governance. Employees received onboarding materials, trainings, and webinars alongside expert support, and the firm tracked user experience and feedback through ongoing surveys. When Bain advises clients on their own deployments, it points to that structure rather than to access alone, as described in its August 25, 2026 partnership announcement with Anthropic.